**The vault is attached to my session and holds a valid OAuth credential, yet the MCP server never seems to receive it. What links the two?**

The URL does. In Claude Managed Agents (beta), attaching a vault (a registered collection of credentials) isn't sufficient by itself. A credential, whether its type is `mcp_oauth` or `static_bearer`, is used only when its `mcp_server_url` refers to the same Model Context Protocol (MCP) server as the `url` in the agent's `mcp_servers` entry. For an agent declaring `https://api.githubcopilot.com/mcp/`, the credential has to point at that server. SDK spellings of the field are `mcpServerUrl` (Java), `mcpServerURL` (PHP), `McpServerUrl` (C#) and `MCPServerURL` (Go). Without a match, the connection is tried unauthenticated. On Amazon Bedrock, AgentCore Gateways replace server URLs.